# Code review: a launch script for a shared Claude Code task list

A teammate submitted this script so that several Claude Code sessions on one project work from the same checklist:

```bash
# Start Claude Code with the shared checklist.
# Run /tasks to view it.
CLAUDE_CODE_TASK_LIST_ID=my-project claude
```

**The variable is right.** `CLAUDE_CODE_TASK_LIST_ID` is how a task list gets shared across sessions. It makes Claude Code use a named directory under `~/.claude/tasks/`.

**The second comment is wrong.** `/tasks` opens the background-task view, which lists running shells and subagents. The task list is something else: the to-do items Claude created to plan multi-step work, each marked pending, in progress, or complete. Its toggle is `Ctrl+T`. The comment could also warn that the view holds no more than five tasks at once and that the key does nothing visible until Claude has made a checklist item. Asking Claude "show me all tasks" reveals the rest, and "clear all tasks" removes them.

**One condition is missing.** Only sessions with the task-tracking tools populate the list. If a session doesn't get those tools by default, starting Claude Code with `CLAUDE_CODE_ENABLE_TODO_TOOLS=1` turns them on.

The revised script:

```bash
# Start Claude Code with the shared checklist.
# Ctrl+T toggles it (up to five tasks); /tasks shows shells and subagents.
CLAUDE_CODE_ENABLE_TODO_TOOLS=1 CLAUDE_CODE_TASK_LIST_ID=my-project claude
```

**No extra handling is needed for long sessions.** Tasks survive context compactions. An expanded list also comes back expanded the next time someone launches, with `--continue` or `--resume` for instance, into a session where tasks remain.